# Scenario: an afternoon with Claude Code, a tablet and `/teleport`

Mateo runs Claude Code v2.1.324 in a git repository that has a remote named `origin`. He has Remote Control on, so his tablet at claude.ai/code shows the session running on his laptop.

**1:00.** He works on the default branch with two edited, uncommitted files. The tablet's diff pane lists only those uncommitted changes, which is what it shows on the default branch, or on a branch not ahead of it, when `origin` exists.

**2:00.** He creates a branch from the default branch, commits twice and keeps editing. With commits ahead of the default branch, the pane covers all changes since the split, uncommitted edits included.

**3:00.** He pulls a cloud session into the terminal with `/teleport`. The connected session has no share link, so Remote Control stays on. The tablet doesn't get the pulled conversation's earlier history, yet new messages in both directions now belong to that conversation.

**3:30.** To use the tablet on his original conversation again, he runs `/resume` in the terminal and switches back. A `/resume` switch sends the device neither the title nor the earlier history of the conversation being opened, and new messages follow the terminal.

**4:00.** The connected session now has a share link, and he runs `/resume` to open a different conversation. Remote Control disconnects, since link holders would otherwise see it. The same would happen with `/teleport`, or if Claude Code couldn't check for a link. This check requires v2.1.324 or later. He connects the new conversation from the terminal:

```text
/remote-control
```